When an Etsy seller wants to move a group of listings to another category, or fill in attributes such as colour, occasion or holiday across many listings, the change can be made in bulk, with a preview shown and approval given. In the Claude marketplace plugin Bulk Edit Listings for Etsy, the skill that handles category, colour, occasion and holiday is bulk-edit-attributes.